**Decision guide: is this coding agent ready for the enterprise?**

**Set the goal first.** Jason Clinton, Deputy CISO at Anthropic, has said that achieving zero risk is not a CISO's responsibility in the age of agentic AI. The aim is agentic risk that is "legible and bounded," so that leaders can deliberately accept what they can manage and "the business moves on our terms instead of around us." His statement appears in Anthropic's enterprise guide to securing coding agents, which offers two tests.

**Test one: evaluate the agent.** Leaders can ask six questions to verify that a coding agent is enterprise ready.

1. Does the model refuse when it should?
2. Are actions automatically inspected outside the model before they run?
3. Is blast radius bounded by the environment?
4. Can policy be locked centrally?
5. Is the code the agent writes secure?
6. Can you reconstruct an incident?

**Test two: evaluate the provider.** An AI provider should be held to a checklist similar to the one already used for SaaS providers, with controls such as single sign-on, role-based access, data handling terms and audit logs. For Claude Code, the guide states the following:

- Access can be managed with single sign-on and role-based access control (Enterprise).
- Under its commercial terms, Anthropic doesn't train generative models on code or prompts. The exception is an organization that has chosen to share that data.
- The Anthropic Trust Center holds a SOC 2 Type 2 report and an ISO 27001 certificate.